Why does a verdict server belong on a domain you control instead of a quick tunnel URL? Anthropic's network policy blocks a whole category of hosts, so its calls can't be delivered through them. That category is the reverse-tunnel host, which covers ngrok and similar tunnel services. The restriction applies to any AI security server built for Inference hooks, the Claude Enterprise-only feature that asks your HTTPS service to allow or deny governed requests.